# Variable, `$.state`, or `$.store`: choosing where a Claude Code mod keeps a value

A Claude Code mod draws through a `ui.render` hook and has three places to keep data. Pick by how long the value must last and by what has to trigger a redraw.

**Choose a module-level variable when losing the value is harmless.** It disappears when the module reloads. Claude Code can't see a variable change, so you call `$.ui.invalidate('ui.render')` after changing it. That stays true in a mod that also uses `$.state`. The `hello-tabs` example mod moves its `count` into `$.state` but still calls its `redraw` function, a wrapper around that call, from the tab buttons, because `tab` remains a variable.

**Choose `$.state` when a drawing depends on the value.** It is reactive: any render site whose hook read the value is redrawn on each write, with no invalidate call. It outlives a module reload and ends with the session. `/clear`, `/resume`, and `/branch` also reset it to its default and fire `classic.SessionStart`. A value copied in from `$.store` at `session.start` must be copied again in a hook for that event. Otherwise the default is drawn, and a callback that saves the `$.state` value overwrites the stored one.

**Choose `$.store` when the user expects the value next time**, and plan for gaps. In an Anthropic-hosted cloud environment the store is saved on the session's VM, and a key saved only on another machine or VM resolves to `undefined`. A new cloud session starts without what earlier local or cloud sessions saved, and a session reopened after its VM was reclaimed lacks even its own values. Supply a default on every read:

```javascript
(await $.store.get('count')) ?? 0
```